To check a document against a checklist written in markdown, the Vouch plugin in the Claude marketplace produces what it calls a witness report. That report gives pass or fail per section, a score weighted by severity, and follow-up questions drawn from the markdown. The component that evaluates the target document and generates the report is `vouch-witness`.